**Linking email: which events send it**

The email about linking in Linked billing (Claude Platform, beta) depends on the code exchange, the step in which the app's back end exchanges the code after the customer approves.

| Event | Email |
| --- | --- |
| Approval followed by the code exchange | Yes |
| Approval with no code exchange | No |
| Another approval while still linked | No |

Emails about linking and unlinking point to the customer's Linked platforms page. Some organizations get no emails at all.